Staying compatible with existing implementations and with the OpenTelemetry semantic conventions for MCP is why the Model Context Protocol (MCP) 2026-07-28 exempts three keys from the prefix requirement for `_meta`, its metadata field. These keys propagate OpenTelemetry trace context and appear without a prefix such as `io.modelcontextprotocol/`. Any value supplied for them MUST conform to a W3C format: W3C Trace Context for `traceparent` and `tracestate`, and W3C Baggage for `baggage`.